Adding, changing, and deleting a break reminder or quiet hours in Claude all happen in one place, reached from Claude on the web or Claude Desktop. These optional time controls are a beta feature for Free, Pro, Max, and Ultra users. The path depends on the layout: a person with the older Settings layout goes to Settings > Time and focus, and otherwise the path is Settings > Wellbeing.